# Worked example: forty book-length drafts from Claude Opus 5.5

A training company wants 40 course manuals. Each request carries 50,000 tokens of notes and should return about 200,000 tokens of text in one response.

**Step 1: choose the API.** On the synchronous Messages API, Claude Opus 5.5 writes at most 128K tokens per response, which is short of the target. The Message Batches API raises the ceiling to 300K tokens as a beta capability, provided the beta header `output-300k-2026-03-24` is sent. A 200,000-token manual fits under that limit, so the job goes out as a batch with the header.

**Step 2: find the rates.** Base prices for Claude Opus 5.5 are $4 per million input tokens and $20 per million output tokens. The Batch API halves both, giving $2 and $10.

**Step 3: multiply.**

| | Tokens | Batch rate per million | Cost |
| :-- | :-- | :-- | :-- |
| Input | 40 × 50,000 = 2M | $2 | $4 |
| Output | 40 × 200,000 = 8M | $10 | $80 |
| Total | | | $84 |

The same token counts at base prices would come to $168. The table counts only the notes and the manual text, so treat it as a planning figure.

**Step 4: note the alternatives.** If the company wants to compare drafts from another model, the same header unlocks 300k batch output on Claude Opus 5, Claude Opus 4.8, Claude Opus 4.7, Claude Opus 4.6, Claude Sonnet 5.5, Claude Sonnet 5, Claude Sonnet 4.6 and Claude Haiku 5.5. The dollar figures above apply to Claude Opus 5.5 and would need recalculating with the chosen model's prices.